**Well-formed tool arguments on a model that refuses forcing**

Suppose a `create_invoice` tool needs inputs that follow its `input_schema`, and the application runs on Claude Fable 5.2. Setting `tool_choice` to `any` or `tool` in the Messages API gets a 400 error from that model. Forcing isn't needed for this goal anyway: keep `tool_choice` on `auto`, which leaves Claude free to skip the call, and add `strict: true` to the tool's definition. That property enables strict tool use.